After switching on tracing for the first time, a developer building a genealogy research helper has no idea what a normal trace looks like and wants a baseline to hold hers against.

Anthropic's example trace for the `ant` CLI serves that purpose. The command `ant --debug beta:agents list` lists agents, a beta resource, and prints the HTTP exchange to stderr. The example opens with five lines in this order:

```text
GET /v1/agents HTTP/1.1
Host: api.anthropic.com
Anthropic-Beta: managed-agents-2026-04-01
Anthropic-Version: 2026-10-21
Authorization: Bearer <REDACTED>
```

First comes the request line with method and path. The host follows, then the beta header, the API version header, and the credential with the key hidden. These lines are only the start, because `--debug` prints the whole request and the response, with headers and body for each.